Viktor's company routes Claude Code through an LLM gateway with custom model IDs. His hook meant to refuse Opus 4.6 simply exits 2 whenever it runs, and now it also rejects switches to an unrelated gateway model. The cause lies in how PreModelSwitch hooks (Claude Code v2.1.251 or later, run before a requested model switch) are matched. The matcher is normally compared with the target's canonical name. When Claude Code can't determine one, as with an ID only the gateway knows, every PreModelSwitch hook runs regardless of its matcher.

A blocking hook should therefore inspect `to_model`, the input field naming the destination model, before refusing:

```bash
TO_MODEL=$(jq -er '.to_model // ""') || { echo "Blocked: can't read hook input" >&2; exit 2; }
case "$TO_MODEL" in *opus-4-6*) echo 'Opus 4.6 is retired for this project. Use a newer model.' >&2; exit 2;; esac
```

Gateway IDs without `opus-4-6` now pass through.